The response of List Federation Rule Workspaces, a beta endpoint in the Claude API, has two top-level fields. `data` is an array of `BetaFederationRuleWorkspace` objects describing the workspaces where the federation rule is explicitly enabled. `next_page` is typed as string or null and is defined as an opaque cursor for the following page, but this endpoint always sets it to `null` because every enablement is returned at once.